**Q: Why do my coding agent's runs keep dying on the output limit when its average turn is tiny?**

Averages hide the turn that matters. In an agentic attempt, one turn longer than `max_tokens` (the Claude API's cap on a single response) ends the whole attempt, however short the other turns were.

Anthropic's internal repository tasks show the effect. Almost every turn finished far below 16,384 tokens: given a higher cap, only 1.7% of Claude Fable 5.2's turns went past that length. Yet with the cap at 16,384, it ended 85% of Claude Fable 5.2's attempts. A higher cap buys room for that rare long turn, which is why 64,000 is the setting to use for agentic work.